**Timeline: wrappers, hooks and monitoring on the Claude Code self-hosted runner**

Operators of Claude Code's self-hosted runner may put their own scripts around the program or around `git`, and may watch the runner through health pages and logs. Three versions changed what those scripts and alerts have to handle.

**2.1.283.** Two breaking changes date from this version and were recorded later, in the 2.1.345 changelog. A wrapper's `--system-prompt` or `--append-system-prompt` text began adding to the server's prompt, and replacing that prompt takes the `-file` form of the flag. Anthropic-managed git behind a TLS-inspecting proxy came to need `GIT_SSL_CAINFO` pointed at the proxy's CA file, because `GIT_SSL_NO_VERIFY` may no longer suffice.

**2.1.341.** The runner gained `--health-host 127.0.0.1`, and the orchestrator gained a `/readyz` page. The git commands that start a session changed, so a `git` wrapper must allow new ones such as `symbolic-ref`, `for-each-ref`, `version` and fetches into `refs/worktree/`. Sessions with very long tool lists began starting differently too. For them, a wrapper script must pass on `--session-args-file`, `--sdk-url` and `CLAUDE_CONFIG_DIR`, and it must start 2.1.341 or newer.

**2.1.345.** Background hooks in the host's `settings.json` started running even when a project lists the same hook. A hook listed in both places can therefore run twice, and it belongs in only one. Log lines that alerts may match also changed: `account workload drained` marks a runner's exit, and `RefreshToken call:` and `IssueSessionToken call:` are the other two to look for.